"Control plane" and "data plane" name the two halves of work in Claude Managed Agents. The control plane covers creating and updating agents and environments. The data plane covers running sessions against an agent ID that was stored earlier. Under the recommended arrangement, Anthropic's `ant` CLI handles the first half, and application code, such as a Python program calling `client.beta.sessions.create`, handles the second.